**Q: I added our internal dashboard to Allowed sites in Claude Desktop 3P, so my scheduled task should use it in the built-in browser without stopping to ask. Why does it still ask?**

**Allowed sites** doesn't apply in a scheduled task's run. Claude Desktop asks before each action on a private-network site, and in a scheduled run just one exception counts: a Code session in bypass permissions mode.

Even that exception applies only after you start the run with **Run now**, send it a message, or answer any of its prompts. Its usual conditions still hold: Claude Desktop 19.28495.1 or later, a private IPv4 address, single-label name, or local-network ending such as `.local`, and `mcpPersistentAlwaysAllowEnabled` not set to `false`.